Showing a summary of Claude's reasoning in a streamed Messages API response takes two values in the request: one selects adaptive thinking, where Claude determines whether to think, and the other asks for summarized reasoning text. Both go in the `thinking` parameter, as `"type": "adaptive"` and `"display": "summarized"`. This Anthropic Python SDK call sets them on `claude-opus-5-6` with `max_tokens=20000`:

```python
client = anthropic.Anthropic()

with client.messages.stream(
    model="claude-opus-5-6",
    max_tokens=20000,
    thinking={"type": "adaptive", "display": "summarized"},
    messages=[{"role": "user", "content": "Find the GCD of 1071 and 462."}],
) as stream:
    for event in stream:
        if event.type == "content_block_delta":
            if event.delta.type == "thinking_delta":
                print(event.delta.thinking, end="", flush=True)
```